A flower delivery service feeds tool arguments straight into its order printer. The `place_order` definition requires a stem count and a delivery date, and the developer wants calls to match that definition before anything prints.

Strict tool use on the Claude API is the fit. Adding this property to a tool makes tool names and inputs follow your tool definitions:

```json
"strict": true
```

All tools accept `strict` apart from a short list: `mcp_toolset` (the MCP connector entry, which needs a beta header), the toolsets `computer_toolset_20260801` and `browser_toolset_20260801`, and the wait tool `wait_20261101`. The florist's custom `place_order` tool qualifies, while its supplier catalog reached through `mcp_toolset` does not.

One more limit applies: a user-defined tool with `strict: true` can't list a code execution caller in `allowed_callers`.